**Q: Which model does the Claude Customer Support Agent start on, and how does switching work?**

It starts on Claude Haiku 4.5. In the Claude Customer Support Agent quickstart from anthropics/claude-quickstarts, a state variable named `selectedModel` controls which model is currently selected, and the README shows it initialized with the Haiku 4.5 ID:

```typescript
const [selectedModel, setSelectedModel] = useState("claude-haiku-4-5-20251001");
```

Switching happens in the UI through a dropdown component that updates `selectedModel`. The available models are defined in the `models` array in `ChatArea.tsx`, where the README lists Claude Haiku 4.5 and Claude Sonnet 4.6 (`claude-sonnet-4-6`).